Kwame coordinates volunteers for a food bank and wants Claude to create shared documents in Zoom and read existing ones back as text. The partner-built Zoom plugin in Anthropic's knowledge-work-plugins repository includes a dedicated Zoom Docs MCP connector, and its OAuth guide names one scope for each direction. Adding `docs:write:import` enables Docs creation through the `create_file_with_content` tool. Adding `docs:read:export` enables Docs retrieval, reading file content in Markdown format through the `get_file_content` tool. He adds whichever he wants, here both, and exports the resulting token under the Docs connector's own variable:

```bash
export ZOOM_DOCS_MCP_ACCESS_TOKEN="YOUR_DOCS_ACCESS_TOKEN"
```

If he later wants whiteboards too, these scopes do not cover them. Zoom Whiteboard MCP uses a separate scope set, described in the plugin's whiteboard skill.